**Practice set: four problems on Claude Managed Agents, with solutions**

Claude Managed Agents lets Claude use built-in tools, called the agent toolset, inside sessions. Try each problem before you read its solution.

**Problem 1.** An agent on Amazon Bedrock must look up recent information on the web. Which tool can it use?

*Solution.* The built-in `web_search` tool is not available on that platform. The agent can search with AWS's Web Search Tool, and the route to it is Amazon Bedrock AgentCore Gateway.

**Problem 2.** Name the endpoints that the data-handling status of Claude Managed Agents covers, and give that status.

*Solution.* There are three: `/v1/agents`, `/v1/sessions` and `/v1/environments`. None is eligible for HIPAA. For zero data retention (ZDR) they are also ineligible, apart from self-hosted Managed Agents under Legacy ZDR.

**Problem 3.** One agent uses only file tools such as `read`, `write` and `edit`. Another uses `bash` as well. Is either one eligible for HIPAA?

*Solution.* Neither is. HIPAA ineligibility extends to every Managed Agents sub-feature, and the agent toolset is one of them, so the choice of tools makes no difference.

**Problem 4.** A developer changes an agent's model from `claude-opus-4-8` to `claude-opus-5-6` and asks whether the toolset's beta header can now be dropped.

*Solution.* It cannot. No model has the toolset outside beta, so requests that use the built-in tools still carry `managed-agents-2026-04-01`.